**`HTTPS_PROXY`, `NODE_EXTRA_CA_CERTS` and mTLS variables in cached Claude Code server-managed settings**

`HTTPS_PROXY`, `NODE_EXTRA_CA_CERTS`, `CLAUDE_CODE_CLIENT_CERT` and `CLAUDE_CODE_CLIENT_KEY` are proxy and TLS variables; the last two hold the mTLS client certificate configuration. When an organization on Claude for Teams or Claude for Enterprise delivers them in the `env` block of server-managed settings, Claude Code does not apply the cached values at startup. It withholds them until the server confirms the payload for that session. Endpoint-managed settings, deployed through MDM or `managed-settings.json`, are not subject to this withholding.